**So with oncall-kit, Claude doesn't detect incidents itself and my existing alerts still do that job?**

Right. The `oncall-setup` skill in Anthropic's oncall-kit states that there is no detection routine to install. Detection stays in the team's deterministic alerting, and Claude's alert investigation routine posts diagnoses for alerts that fire. The skill covers one special case, a service that is launching without any alerts. Claude still doesn't install a detection routine for it. It proposes starter alert rules instead, following `templates/routines.md`, the template file from which the kit's routine messages are also generated.